Questions sent to `/claude-api latency-optimize` are answered for the developer's own Claude API code, using what that code and its logs show. Take "is fast mode worth it for us?", where fast mode is a paid speed option. The first sentence of the reply says whether it is likely worth measuring in this project and why, which is different from ruling on an untested change. Cost is placed next to gain. No files change and no workflow begins, and the reply closes with a single offer to measure, price included.